**Q: For single-member operations on a workspace in the Anthropic Go SDK, which ID is the string argument? The URL has two.**

It's the user ID. On the beta sub-service `client.Beta.Organization.Workspaces.Members`, the methods `Get` (GET), `Update` (POST) and `Remove` (DELETE) all act on /v1/organizations/workspaces/{workspace_id}/members/{user_id}, and each takes `userID`, not `workspaceID`, after the context. A params struct follows: `anthropic.BetaOrganizationWorkspaceMemberGetParams`, `anthropic.BetaOrganizationWorkspaceMemberUpdateParams` or `anthropic.BetaOrganizationWorkspaceMemberRemoveParams`. `Get` and `Update` return `*anthropic.BetaWorkspaceMember`, while `Remove` returns `*anthropic.BetaOrganizationWorkspaceMemberRemoveResponse`.

```go
member, err := client.Beta.Organization.Workspaces.Members.Get(ctx, userID, getParams)
member, err = client.Beta.Organization.Workspaces.Members.Update(ctx, userID, updateParams)
removed, err := client.Beta.Organization.Workspaces.Members.Remove(ctx, userID, removeParams)
```